**Q: I'd like a side-by-side layout on a Notion page, text on the left and more text on the right. How is that structured in the API, and are there rules about creating it?**

Side-by-side layouts use two block types, `column_list` and `column`. The Notion API reference in the notion-api skill of Anthropic's claude-tag-plugins repository gives both the payload `{children?}`. The children of a `column_list` are `column` blocks, and the columns hold the content blocks, such as paragraphs. For your layout, that means one `column_list` containing two `column` blocks, each containing a paragraph.

Creation has two minimums: the `column_list` must be created with at least 2 columns, and each column must have at least 1 child.